**Comparing four tool families in Tableau's plugin for Claude**

The Tableau plugin in the Claude marketplace is made by Tableau itself, under the tagline "Helping agents see and understand data." Its tools fall into families named after the object they concern. The table sets four of those families side by side, sorted by the verb that opens each tool name.

| Family | list | get | update | delete |
|---|---|---|---|---|
| Views | `list-views` | `get-view`, `get-view-data`, `get-view-image` | none | none |
| Custom views | `list-custom-views` | `get-custom-view-data`, `get-custom-view-image` | none | none |
| Workbooks | `list-workbooks` | `get-workbook` | none | `delete-workbook` |
| Extract refresh tasks | `list-extract-refresh-tasks` | none | `update-cloud-extract-refresh-task` | `delete-extract-refresh-task` |

Views have four tools and custom views have three. The two families nearly mirror each other, since both have a list tool, a data tool and an image tool, but `get-view` has no custom view counterpart on the listing. Neither family has a tool whose name begins with `update` or `delete`.

Workbooks and extract refresh tasks have three tools apiece, and both include a delete tool. They part ways on the third member. For workbooks it is `get-workbook`, and for extract refresh tasks it is `update-cloud-extract-refresh-task`. That update tool is the only name in its family to contain the word `cloud`; the list and delete tools for extract refresh tasks are named without it.